Kenji, a data engineer, needs Claude Code sessions to read CSV files from two S3 buckets, and only from one folder in each. His first idea is a policy that covers all of S3, since that is quicker to write.

The self-hosted Agent Proxy can sign these requests as its own AWS identity through a secrets file entry with `identity: aws_credentials`. It signs only for the entry's `allowed_hosts`, which must be exact hosts, and the file may contain only one such entry.

Three steps keep the data access narrow. Kenji lists each bucket's own S3 host in the entry. He grants S3 access per bucket and per prefix, so the identity reaches just those two folders. He keeps S3 Block Public Access turned on. After adding or changing the entry, he restarts the proxy.